**What `claude_code.hook_registered` says about a hook**

Each `claude_code.hook_registered` event in Claude Code's OpenTelemetry export describes one configured hook. `hook_event` gives the hook event type, such as `"PreToolUse"` or `"PostToolUse"`. `hook_type` gives the implementation: `"command"`, `"prompt"`, `"mcp_tool"`, `"http"`, or `"agent"`. `hook_source` gives where it is defined: `"userSettings"`, `"projectSettings"`, `"localSettings"`, `"flagSettings"`, `"policySettings"`, or `"pluginHook"`. `hook_matcher`, the matcher string from the hook configuration, appears only when a matcher is set and this variable is on:

```bash
export OTEL_LOG_TOOL_DETAILS=1
```